**Q: If I tell Claude to put a flagged transaction off until later, I assume it still gets written down somewhere in the close packet?**

That is what the skill calls for. In the month-end-prep skill of Anthropic's small-business plugin, open items that the business owner deferred should appear in the Action Items sheet of the close packet and not be silently dropped. The close packet is the final artifact that the owner files or shares with their accountant. Explicitly deferring a flag, for example with "mark that as 'to review later'", counts as acknowledging it at the skill's Step 6 gate, where every flag must be resolved or deferred before export.